A screenshot taken right after pressing submit is the only record that a translation agency's developer kept. She maintains the staff glossary builder and needs to update a ticket: waiting on Anthropic, or not?

The wording in the screenshot settles it. For an Enterprise Frontier Safeguards (EFS, in beta) application in Anthropic's Verification Portal, **In review** on the application's page means that it was submitted and a decision is coming. A message after submitting that the organization isn't eligible yet means that the portal didn't send the application, so no decision follows and waiting achieves nothing.

A third case arises before any form appears. If the portal shows a button such as **Set up organizations** or **Accept terms** in place of the application, the company is already eligible and goes straight to the Finish setup step.